Chat and Cowork unified, which brings Cowork's features into claude.ai chat, has its own figures in the Claude Enterprise Analytics API. Once a user starts using it, their usage moves out of the chat and Cowork figures and into the unified ones. Usage from the days before they started remains under chat or Cowork. Organization-wide figures, such as total token usage, total cost, and overall active user counts, do not change as a result.